**A parent task waiting on its children: an MCP future-work idea**

Consider a complex analysis that needs several data-gathering steps, each tracked under a separate task ID linked back to the main job. The main job stays pending until all required steps are done, possibly showing a new status named `tool_required`, while the server watches the steps and moves the parent forward. The Model Context Protocol (MCP) proposal SEP-1686 (created 2025-10-20) called this nested task execution and left it as a future enhancement outside the accepted design. Current protocol requirements live in the MCP specification, not in this historical proposal.